Claude Haiku 5.5 refusals carry no credit token, which limits what client-side fallback does during streaming. Client-side fallback is the beta SDK middleware that retries refused Messages API requests on other models. In the TypeScript, C#, Java, and Ruby SDKs, it never retries a Claude Haiku 5.5 refusal in a stream. In the Python, Go, and PHP SDKs, it retries one only before any output. Streaming code should still check the stop reason.